The `org_library_submission_*` activity types in the Compliance API track skills and plugins submitted to the organization library. `org_library_submission_created` means a member submitted one of their own skills or plugins for publication. `org_library_submission_resolved` means a submission was accepted or denied, or an accepted one finished publishing. `org_library_submission_withdrawn` means a pending submission was withdrawn before any reviewer decided on it. All three appear in `GET /v1/compliance/activities`.